**Keeping the Anthropic Python SDK working under Pydantic v1**

Pydantic v1 support is a requirement for code in the anthropic-sdk-python repository, so a contribution cannot assume Pydantic v2. The repository's CLAUDE.md names two files through which v1/v2 differences should be routed: `_compat.py` and `_models.py`. For the specific job of reading the fields of a model, the guidance points to one helper, `anthropic._compat.get_model_fields`.